**Catalog: the connectors listed for Claude for Financial Advisors**

Connectors bring data from third-party systems into Claude. The README of Anthropic's Claude for Financial Advisors plugin lists 23, grouped here by what they supply.

*Research, fund information and analytics (6).* BlackRock brings Advisor Center's portfolio analytics, model portfolios and investment research resources. Capital Group supplies research with each piece's author, publish date and source link. Franklin Templeton provides publicly approved fund and share-class information. Invesco offers portfolio intelligence and practice management insights, MSCI its proprietary data and analytics, and Vanguard information on its model portfolios and advisor investment solutions.

*Client records and meeting context (4).* Wealthbox, Zocks, Jump and Nevis.

*Prospecting (1).* FINNY connects campaign results by channel and sequence step, and lets advisors enrich prospect lists or upload new ones.

*Portfolio and custody (5).* Addepar, Black Diamond, Envestnet Tamarac, Orion Advisor Solutions and Schwab.

*Planning, tax, estate and alternatives (6).* 55ip, CAIS, Conquest Planning, iCapital, MoneyGuide and Wealth.com.

*Book of business (1).* Flourish Financial.

These 23 join connectors already available in Claude, among them Microsoft 365, Salesforce, Box, FactSet, S&P Global and Morningstar.

Some partners also offer a full plugin of their own. At the time of the README, S&P Global and LSEG already had one, and BlackRock was launching one for Advisor Center.